# Decision guide: where to look for Claude Cowork data

An administrator who runs Claude Cowork, the Claude product for delegated multi-step work, has two usage channels and one telemetry feed. The usage channels are the claude.ai admin dashboard and the Analytics API. Between them they cover everything from broad active user trends to the skills and connectors that see the most use.

| What you need | Where to go |
|---|---|
| A view of Cowork beside Chat and Claude Code | Admin dashboard |
| Programmatic, per-day usage data | Analytics API (Enterprise plan only) |
| Real-time, event-level session telemetry | OTEL endpoint |

**Choose the admin dashboard** when you want to read figures, from active users to Cowork sessions, without writing code. It refreshes once a day, which makes yesterday's data available today.

**Choose the Analytics API** when you are on the Enterprise plan and want data in your own reporting. For each user and day it gives distinct sessions started, tool actions completed, dispatch turns, messages sent, skill invocations and connector invocations, the last two as both total and distinct counts. Org-wide summaries supply Cowork's daily, weekly and monthly active users (DAU, WAU, MAU) next to those of Chat and Claude Code. Every entry in the skill and connector rankings shows how many Cowork sessions invoked it.

**Choose OTEL (OpenTelemetry)** when daily figures are too slow or too coarse. The endpoint exports Cowork session data to a SIEM (security information and event management) system or an observability platform. Organizations running parent-child should try it in a sandbox first.